Anthropic's customer Q&A with RAINN (the Rape, Abuse & Incest National Network) is an interview with William Bondurant, the organization's CTO. Listed under the Beneficial Deployments category, it classifies RAINN as a small organization in North America. The conversation, edited for length and clarity, covers how RAINN's engineering team uses Claude Code to build infrastructure for crisis support while the crisis support itself stays fully human.